**`.env` or `values.yaml`: the file that an Owner compares with the tunnel's page**

`.env` holds the tunnel ID and domain for a Docker Compose install of a Claude Enterprise MCP tunnel, and `values.yaml` holds them for a Helm install.

```bash
TUNNEL_ID=tnl_01...
TUNNEL_DOMAIN=abc123.tunnel.anthropic.com
```

Ask an Owner to compare both values with the tunnel's page in claude.ai, since the setup component can't detect a wrong domain. For another install of an existing tunnel, enter that tunnel's ID and domain again.